Setup order matters when preparing an Enterprise Admin API key, the credential for managing a Claude Enterprise organization. Obtaining access to the Claude Enterprise Analytics API comes ahead of creating a key that carries `read:analytics`. In the same way, turning on the Compliance API is the step that precedes creating a key with Compliance API scopes. A key meant to hold both kinds of scope needs both preparations done.